A `tool_addition` or `tool_removal` block stops having effect once the message holding it is dropped during cleanup after threshold compaction (beta, `compact_20260112` edit) on the Claude API. That cleanup is permitted at a later `compaction` block, provided it has a summary and no async tool call was running at it. You can then remove all messages before that block, and any tool additions or removals among them are undone.